Building a sophisticated AI application without writing code is the purpose behind one platform featured among Anthropic's customer stories. A PE teacher or an entrepreneur with no programming background can state requirements in natural language and end up with an AI product. The service that offers this is ChatAndBuild, a no-code app development platform powered by AI.